How often does Claude pick the right intent for a support ticket, and what does each classified ticket cost? Anthropic's sample ticket routing evaluation answers these two questions, although a team with other priorities might have to measure additional dimensions. The metrics behind the two questions are named accuracy and cost per classification.